**Q: I'm running Opus 4.7 through the Python Agent SDK and get no thinking text back at all. Did I break something in my config?**

Probably not. When version 0.1.65 of the Claude Agent SDK for Python shipped, Opus 4.7's default thinking display behavior was `"omitted"`, which matches what you describe.

That release added a `display` field to the `ThinkingConfig` types, and the SDK forwards it to the CLI as the `--thinking-display` flag. The field let callers override Opus 4.7's `"omitted"` default and receive summarized thinking text. Upgrade to 0.1.65 or later if needed, then set `display` in your thinking configuration. Expect the thinking text you receive this way to be summarized.